A trivia-night app generates quiz rounds. Casual players should always get the newest question-writing behavior, but the monthly league needs the same setup in every city for the whole tournament, even if the developer makes edits midway.

One agent in Claude Managed Agents serves both, because the agent `version` is optional when creating a session. Omitting it, or using the string shorthand, selects the latest version at session-creation time. Passing it explicitly as `{type: "agent", id, version: N}` pins the session for reproducibility. In Python:

```python
# Casual play: latest version when the session is created
casual = client.beta.sessions.create(
    agent="agent_abc123",
    environment_id=environment_id,
)

# League play: pinned
league = client.beta.sessions.create(
    agent={"type": "agent", "id": "agent_abc123", "version": 8},
    environment_id=environment_id,
)
```

Casual sessions created after an edit pick up the new version, while league sessions keep starting on version 8.